**Just hacking on my laptop with the Claude API this weekend. Key or login, which is recommended?**

For local development, the recommended choice is to sign in with `ant`, the command-line tool for the Claude API. Once it is installed and you have a Claude Console account, run:

```bash
ant auth login
```

A browser window opens. On your first sign-in you select an organization, a step that applies only if you belong to more than one, and then you select a workspace. An API key remains available as the other option. The sign-in recommendation is specific to local work: code in CI, or on a server with an identity provider, should use Workload Identity Federation instead.